**We're porting a Claude agent from Python to Rust. I assumed every Anthropic SDK ships the tool runner, so what's it called in the Rust one?**

There is no Rust equivalent to look for: the Rust SDK has no tool runner. That beta helper, which executes tools when Claude calls them and manages the request/response cycle, is available in the Python, TypeScript, C#, Go, Java, PHP and Ruby SDKs.

A Rust application uses the manual loop for tool use. Your own code takes over the jobs that the runner did in Python: it checks each response for a tool call, runs the tool, sends the result back to Claude, and keeps track of the conversation state between requests.